Explicit permission is what Anthropic needs before any enterprise data can be used for training Claude models. An organization that hasn't given that permission doesn't have its data trained on. The commitment is worded for enterprise data in general, and it answers the training question for organizations evaluating Anthropic's beta Zero Data Retention offering, Enterprise Frontier Safeguards (EFS).